A university lecturer preparing a lesson on agent costs wanted students to see with their own eyes how the handling of old screenshots affects caching. He needed a baseline that removes nothing and a deliberately poor version to compare against.

The computer-use-best-practices quickstart in Anthropic's claude-quickstarts repository offers both through one setting, `cfg.image_prune_strategy`. The default is `"interval"`, which keeps the request prefix stable for many turns at a time. Two other values are accepted:

```python
cfg.image_prune_strategy = "none"
cfg.image_prune_strategy = "simple"
```

Choosing `"none"` turns screenshot pruning off entirely, so every image stays in the history. Choosing `"simple"` keeps the last N images, the cache-hostile behaviour that changes the prefix every turn once N is exceeded. The README presents `"simple"` as a way to see that behaviour for comparison. Students can follow the difference in the `[usage]` line, which reports `cache_read` versus `in` each turn.